The clinical-trial-protocol skill in the anthropics/healthcare repository specifies five elements for documenting an unanticipated problem in a clinical trial. The record contains a description of the problem, an analysis of how it meets the unanticipated-problem criteria (unexpected, related or possibly related to the research, and suggesting greater risk of harm), the actions taken to prevent recurrence, the impact on the research and on participants, and any protocol amendments or corrective actions implemented.